**Worked Example: One Shipment with Waybill.ge**

This illustration follows an accountant at a company in Georgia who uses Waybill.ge, a plugin from the Claude marketplace that connects Claude to a company's financial systems. Every step maps to a capability in the plugin's listing, and every request is made in plain language.

1. **Look up the customer.** Before preparing paperwork, the accountant asks Claude to check the customer's company in NAPR, the public registry.
2. **Check a rate.** The deal was discussed in another currency, so the accountant asks for the official NBG exchange rate.
3. **Issue the documents.** The accountant asks Claude to issue an RS.GE e-waybill and an e-invoice for the sale. Waybill.ge supports both issuing and tracking these electronic documents, so a later request can track them.
4. **Follow the goods.** A question about the QuickShipper delivery comes next, followed by one about a company vehicle in GeoNav. Both are read-only questions, which retrieve information and change nothing.
5. **Ask about the bank account.** The company banks with TBC Bank, so the accountant asks a read-only question about that account. Accounts at Bank of Georgia and ProCredit Bank can be queried on the same terms.
6. **Compare with the books.** A final read-only question goes to the company's accounting, which Waybill.ge supports for Balance.ge or 1C (OneSoft).

Only step 3 creates anything. Steps 1 and 2 are checks against the registry and the official rates, and steps 4 through 6 stay within read-only access.